Previewing the edited size of a prompt is a job for token counting. Context editing, in beta on the Claude API, clears old content on the server, so the history an application stores can be larger than what Claude receives. Submit that history to the token counting endpoint together with the edits planned for the real request. The post-edit size comes back at the top level as `input_tokens`, while the untouched size is nested as `context_management.original_input_tokens`. A reply of `{"input_tokens": 25000, "context_management": {"original_input_tokens": 70000}}` means 70,000 tokens before clearing and 25,000 after.